**Freeing context space in Claude by checking what is active**

A paid-plan user who wants more of Claude's context window available for a conversation can review how many token-heavy features are switched on. Context is managed automatically for most conversations, yet paying attention to this count still helps preserve space. The features to watch, because they are token-intensive, are Claude's tools and connectors.